**Which beta header do I need for Claude Managed Agents?**

The required header value is:

```
managed-agents-2026-04-01
```

Beta headers give access to experimental features and new model capabilities before they become part of the standard API. Claude Managed Agents is still in beta on both the Claude API and Claude Platform on AWS, and this is the beta header it requires. Keep it in mind when you take an agent that you built in the Claude Console's visual agent builder and start running it from your own code through the API. Copy the value exactly as written, including the date at the end, `2026-04-01`.